**Q: We've shipped plenty of web integrations. What tends to bite people with a Probe SDK preflight gate?**

The Zoom plugin's "Probe SDK Preflight Readiness Gate" use case, which covers running Zoom's Probe SDK before join or start flows, names three risks. First is drift in the renderer and the report schema across versions, meaning they can differ from one version to another. Second, browser support changes over time. Third is incomplete cleanup, which causes residual device or network usage. For further help, the use case points to the plugin's probe-sdk runbook and probe-sdk troubleshooting pages. The Zoom plugin is a partner-built Claude plugin in Anthropic's knowledge-work-plugins GitHub repository.